**Q: Which Claude Tag settings show up for a Slack workspace in the update response? And is the reply mode just a plain string?**

In the example response of the Claude API's beta Update Slack Workspace endpoint (`POST /v1/organizations/claude_tag/slack_workspaces/{id}`), the `settings` object has six fields: `enabled`, `environment_id`, `guest_policy`, `instructions`, `model` and `reply_mode`. The reply mode is not a plain string there. Both `reply_mode` and `guest_policy` appear as objects with a `type` key:

```json
"settings": {
  "enabled": true,
  "environment_id": "environment_id",
  "guest_policy": {"type": "allow"},
  "instructions": "instructions",
  "model": "model",
  "reply_mode": {"type": "automatic"}
}
```

In this example `guest_policy` has the type `"allow"` and `reply_mode` has the type `"automatic"`. The field `enabled` is a boolean, while `environment_id`, `instructions` and `model` are shown as placeholder strings.